**Copying a long conversation in Claude Code on the web loses messages**

*Question:* I tried copying a really long conversation out of Claude Code on the web, and when I pasted it, a bunch of messages weren't there. Is there a better way to grab it?

*Answer:* Look for the Copy conversation button. Claude Code 2.1.348 (December 15, 2026) added it to Claude Code on the web, and it is offered in exactly your situation: when copying a long conversation misses some messages. Availability is limited, though. The button was added to some cloud and Remote Control sessions rather than all of them, so a given session may not offer it.